**What do I say to `wait` when I'm giving up on the job?**

*New to async tools on the Claude Messages API. Claude called the wait tool, I saved that response, and then the user cancelled. Should I close the job first and handle `wait` in another message?*

Handle both in one message. If the last response in `messages` has any `tool_use` block with no result, the message carrying the `failed` result has to answer it. For a held wait call, the recommended answer is `A result arrived.`

```json
{
  "role": "user",
  "content": [
    {"type": "tool_result", "tool_use_id": "toolu_02", "content": "A result arrived."},
    {"type": "tool_result", "tool_use_id": "toolu_01", "status": "failed",
     "content": "Job 12. This tool call was stopped before it finished. Its outcome is unknown."}
  ]
}
```

Here `toolu_02` is the wait call and `toolu_01` is the cancelled job.